**Q: For RAG over analyst notes and market commentary, is there a finance-tuned embedding model, and can I pick a small vector size to save storage?**

Voyage AI has one. `voyage-finance-2` is optimized for finance retrieval and RAG (retrieval-augmented generation), and it has a context length of 32,000 tokens.

You can't choose a smaller vector, though. The model has a single embedding dimension, 1024. Options of 256, 512, or 2048 dimensions exist on general-purpose models such as `voyage-4` but not on this one.

```python
import voyageai

vo = voyageai.Client()
notes = ["Margins narrowed in the third quarter."]
result = vo.embed(notes, model="voyage-finance-2", input_type="document")
```

That example uses the `voyageai` Python package. `voyage-finance-2` is listed under the previous generation, and MongoDB's documentation gives its lifecycle status.